**`completed` status on an MCP task**

`completed` in a `tasks/get` response tells Claude Code that a Model Context Protocol (MCP) server's long-running task has finished. Claude Code then gives Claude the normal `tools/call` result, which the server places in the top-level `result` object. When that object contains `isError: true`, Claude Code reports a failure.

```json
{
  "resultType": "complete",
  "taskId": "build-7f3a9c2e",
  "status": "completed",
  "createdAt": "2026-10-22T14:03:07Z",
  "lastUpdatedAt": "2026-10-22T14:09:41Z",
  "ttlMs": null,
  "result": {
    "content": [{ "type": "text", "text": "Build succeeded: 212 files, 0 warnings" }]
  }
}
```